**Which ID goes into the setup call?**

A food-truck scheduling app has claimed a work item for its self-hosted Claude Managed Agents (beta) environment. The Python developer holds the item in a variable named `work` and is unsure which value identifies the session, and where the route-planning skill will end up on disk.

The session ID is `work.data.id`. Pass it as `session_id`, along with `workdir` and `client`, to `AgentToolContext`, the execution context for tool calls:

```python
from anthropic.lib.tools.agent_toolset import (
    AgentToolContext,
    beta_agent_toolset_20260401,
)

async with AgentToolContext(
    workdir="/workspace", client=client, session_id=work.data.id
) as env:
    tools = beta_agent_toolset_20260401(env)
```

With this `workdir`, skills are downloaded to `/workspace/skills/<name>/`. The `tools` variable holds the standard implementations (`bash`, `read`, `write`, `edit`, `glob`, `grep`) and can be passed as `tools` to `client.beta.sessions.events.tool_runner()`.